A board member preparing to discuss a deal has one main worry: the company being bought may depend on a handful of large buyers. She wants that risk visible in the briefing, not buried.

The tear-sheet skill in the S&P Global plugin, in Anthropic's financial-services repository, puts this first in its Corp Dev (corporate development) customer analysis. It treats customer concentration, meaning how much revenue comes from a few top customers, as the single most important signal there. The test it poses is whether the top 5 customers account for more than 30% of revenue, which it calls critical for acquisition risk.

If the tools return any data on top customers or revenue concentration, the skill tells Claude to highlight it prominently. The finding appears in the 2-3 sentence customer paragraph of the Revenue Mix & Customer Profile section.